**Comparison: two kinds of voice dictation in Claude Code 2.1.332**

Claude Code 2.1.332 lengthened the limits on voice dictation and added cases in which it stops. The changelog describes tap-mode dictation, which a tap starts, separately from dictation in the VS Code extension. The numbers are the same for both, while the stop conditions listed differ.

| | Tap-mode dictation | VS Code dictation |
|---|---|---|
| Silence limit | 60 seconds without new words | 60 seconds without recognized speech |
| Total limit | 10 minutes | 10 minutes |
| Earlier limits | 15 seconds and 2 minutes | 15 seconds and 2 minutes |
| Stops and says why | You edit the prompt, a panel covers it, or the connection or a separate recorder program is lost | The microphone stops sending audio, or the panel stays hidden |

Tap mode has two further behaviors. When it reaches either time limit, it keeps the dictated text unsent, and the next tap adds to that text. It also stops when you send the prompt. Sending is listed as a plain stop, apart from the cases in which dictation explains itself.

For VS Code, the stated effect of the longer limits is that the microphone can stay on longer before dictation stops by itself. A 30-second pause shows the difference in either kind: it passed the old 15-second limit, but it is within the 60 seconds allowed in 2.1.332.